Keeping sensitive data out of the value, staying consistent from session to session, and documenting the schema are the three habits recommended for developers who identify users joining Zoom meetings from a web application. The Zoom plugin for Claude, in Anthropic's knowledge-work-plugins GitHub repository, lists them as its best practices for tracking IDs in the Zoom Meeting SDK for Web.